**What triggers PostModelSwitch hooks in Claude Code**

PostModelSwitch hooks (Claude Code v2.1.251 or later) run after any of these changes to the session's model:

- a switch that the user or a client requested
- an automatic model fallback, which changes the session's model
- a setting such as `opusplan` entering or leaving plan mode
- the model being restored when a session is resumed

They do not run when a model from a fallback model chain serves a turn. That substitution lasts a single turn, and the session's model stays the same.